**The Rivet SDK preflight runbook in the Zoom plugin**

The partner-built Zoom plugin in Anthropic's `anthropics/knowledge-work-plugins` repository includes a short checklist called the Rivet SDK 5-Minute Preflight Runbook, stored at `skills/rivet-sdk/RUNBOOK.md`. It is meant to be worked through before deep debugging of an integration built on Zoom Rivet. The runbook describes itself as a recommended operational convention rather than a required skill file, and it names `SKILL.md` as the skill's entrypoint.

A caution about naming comes near the top. SDK and API names can drift from one version to another, so the runbook asks developers to validate names against the changelog and TypeDoc before release.

The first numbered step establishes the integration surface, and it has three parts. The developer confirms that the project is a server-side Node.js integration using the `@zoom/rivet` package. Next come the module boundaries: the runbook lists Chatbot, Team Chat, Meetings, Phone, Accounts, Users and Video SDK. The last part is the operating mode, which may be event receiver mode, API-only mode, or both.

The second step covers credentials, which vary with the modules and flows in use. Each module's auth flow needs a `clientId` and a `clientSecret`. Webhook verification uses `webhooksSecretToken`, which is required for receiver flows. S2S (server-to-server) modules need an `accountId`, while User OAuth modules need both a `redirectUri` and a `stateStore`. An app that receives events through a User OAuth module therefore has five values to confirm: `clientId`, `clientSecret`, `webhooksSecretToken`, `redirectUri` and `stateStore`.